After an Amazon S3 bucket's default key changes, an attach request for a bucket that no workspace uses yet is refused under Enterprise Frontier Safeguards (beta). If your own tooling built the IAM roles, you can keep the bucket and adopt the new key by redoing the registration. Begin by deleting the existing External Storage. Grant key use to all roles other than `media-erasure`, and permit Amazon S3 to call `kms:GenerateDataKey` in the key policy. Make the key the bucket's default encryption, then register and activate the bucket again. Roles set up by Anthropic's CloudFormation or Terraform files have no supported path to a second key.